For production, the partner-built Zoom plugin's RTMS bot guide, in Anthropic's knowledge-work-plugins repository, recommends taking a Real-Time Media Streams bot's retry settings from environment variables. Initial connection values come from `RTMS_CONNECTION_TIMEOUT_MS`, `RTMS_CONNECTION_MAX_ATTEMPTS` and `RTMS_CONNECTION_RETRY_DELAY_MS`; reconnection from `RTMS_RECONNECT_MAX_ATTEMPTS` and `RTMS_RECONNECT_BASE_DELAY_MS`; pings from `RTMS_KEEPALIVE_INTERVAL_MS` and `RTMS_KEEPALIVE_TIMEOUT_MS`; and the webhook wait from `RTMS_WEBHOOK_WAIT_TIMEOUT_MS`. A parsed integer or a default is used for each, as in this line from the `loadConfig()` function:

```javascript
reconnect_max_attempts: 
    parseInt(process.env.RTMS_RECONNECT_MAX_ATTEMPTS) || 3,
```